Which identity does a grant present in self-hosted Claude Managed Agents: a user, or the agent? It presents the agent. The object is called a workload authorization grant, and it does not identify a user. Inside it are the ID of the agent plus tenant and workspace IDs, and with the documented configuration for grants each of those two reads `default`. A scope placed on a `wag` vault credential travels in the grant too, and so does the credential's authorization server tenant, named `aud_tenant`.